Midway through a task, a real-estate listing agent that uses server tools got a refusal from Claude. Its handler threw away the half-written answer and resent the original body to a backup model with the refusal's token. The Claude API answered with a 400:

```text
fallback_credit_token: this token must be redeemed by continuing the partial response (append the assistant content from the refusal)
```

This message comes from fallback credit (beta, `fallback-credit-2026-07-01`), which credits cached input on such retries. It means that server tools ran before the refusal. The retry must continue the partial response, so the handler keeps the refusal's assistant content and appends it to the request.

One exception applies. If the request also set an output format or forced a tool, neither retry form can redeem the token, and it should be discarded.